On Claude Platform on AWS, AWS IAM controls the user profile routes through six actions in the `aws-external-anthropic` namespace. Each action authorizes one route:

| Action | Route |
| --- | --- |
| `CreateUserProfile` | `POST /v1/user_profiles` |
| `GetUserProfile` | `GET /v1/user_profiles/{id}` |
| `ListUserProfiles` | `GET /v1/user_profiles` |
| `UpdateUserProfile` | `POST /v1/user_profiles/{id}` |
| `DeleteUserProfile` | `DELETE /v1/user_profiles/{id}` |
| `CreateUserProfileEnrollmentUrl` | `POST /v1/user_profiles/{id}/enrollment_url` |

The enrollment URL route has an action of its own, separate from `CreateUserProfile`.